**My understanding is that Anthropic looks up the user profile ID on each Claude request, whichever cloud it comes through. Correct?**

Only partly. Some cloud platforms that offer Claude check the user profile ID, which identifies your end customer, on every request, and how it's checked depends on the platform receiving the request.

Amazon Bedrock and Claude Models on Google Cloud (Google managed) reject malformed IDs with a `400` (Bedrock on the requests that can carry an ID), yet a successful response there doesn't confirm that the ID matches one of your user profiles. On Microsoft Foundry deployments hosted on Anthropic, a request carrying the ID of a profile from your Claude API organization returns a `400` until the organizations are linked.